After saving an OpenTelemetry destination, you can't read its header values back in the Claude Console, because the Console doesn't display them again. Those values are also the only place where credentials should go, such as the key in your observability platform's API key header. The Claude API attaches the headers to each request it sends to the destination, and you enter them in the **Request headers** field.